Mateo writes firmware on a Windows laptop and runs his Claude Desktop sessions over SSH on a Linux build server. One of his plugins formats code automatically after each edit when he works locally, but on the server the formatting never happens, and he has started running the formatter by hand.

The formatting step is one of the plugin's hooks. To use a plugin in an SSH session, Claude Desktop copies it to the remote machine, and it can leave the hooks out of that copy. Hooks that were left out don't run in the SSH session. One case where Desktop omits them is when either end runs Windows: your own computer or the remote machine. Mateo's Windows laptop is enough to cause the omission, even though the server runs Linux.